SuperLawyer, the Claude-powered AI legal assistant from Law&Company, attracted 6,000 users within 180 days, according to Anthropic's case study on the company. The case study puts that figure at 20% of South Korea's practicing lawyers. Law&Company is a South Korean company, and its assistant helps lawyers reduce time spent on legal research and document preparation.